A student who wants tutoring at any hour, in one of more than 20 languages, can ask plain-language questions about course material on StudyFetch and get an explanation fitted to their own learning style. The same Claude-powered tutor also analyzes lectures and produces study materials. StudyFetch calls this 24/7 AI tutor Spark.E, as described in Anthropic's customer case study.